# Briefing: What the τ-bench Setup Guide Asks of Claude

TAU_BENCH_SETUP.md, part of Anthropic's "Picking the Right Model" workshop, includes notes addressed to Claude for when it sets up tau2-bench, Sierra's agentic tool-use benchmark, on an attendee's behalf.

**API key.** The key belongs on the `ANTHROPIC_API_KEY=` line of `.env`, a file made with `cp .env.example .env`, where it replaces `<your_key_here>`. Lines for OpenAI, ElevenLabs, Deepgram and OpenRouter go unused in the workshop and can stay unchanged. Claude is told to check for the key before anything else:

```bash
python3 -c "import os; print('set' if os.environ.get('ANTHROPIC_API_KEY') else 'missing')"
```

On `set`, Claude writes the value in with Python so it never reaches the transcript:

```bash
python3 -c "
import os
key = os.environ['ANTHROPIC_API_KEY']
with open('.env') as f: s = f.read()
s = s.replace('ANTHROPIC_API_KEY=<your_key_here>', f'ANTHROPIC_API_KEY={key}')
with open('.env','w') as f: f.write(s)
"
```

On `missing`, Claude has the user edit `.env` and then continues. Hunting for the key in shell profiles or credential stores is ruled out.

**Background runs.** Tailing gives no progress information. Stdout from `tau2` is buffered, and `results.json` starts as `"simulations": []` and is populated only once the run finishes. Claude is to wait for the process to exit, for example with:

```bash
until ! pgrep -f "tau2 run" > /dev/null; do sleep 3; done
```

**Reading results.** After exit, Claude reads the output file and the raw results at `data/simulations/<timestamp>_.../results.json`. Each item in `simulations` carries its reward at `reward_info.reward` and may carry a `termination_reason`. The command `tau2 view` browses the same results interactively.